**Testing my connector's forms in Claude chat, one timed out after about a minute and a half and another stayed open well past three minutes. Is something broken?**

That spread is expected. For Model Context Protocol (MCP) elicitation, which lets a remote server ask the person for input during a tool call, the longest time to answer on specification version 2026-07-28 isn't the same in every Claude chat conversation. It runs from about 90 seconds to a little under four minutes.

What gets timed also varies. Some conversations limit each answer, others limit the whole tool call from the moment it starts, and some apply both. Your server can't tell which applies, so plan for 90 seconds and accept an answer and its `requestState` for at least four minutes.